**Glossary for Asset Management Teams Using Claude**

**Claude for Financial Services.** This is the name of Anthropic's offering aimed at banks, insurers, asset and wealth managers, and fintech firms. One package combines Claude's models, apps, financial data plugins, and implementation support. Anthropic gives its goal as helping firms serve clients, analyze markets, and manage risk faster.

**Portfolio reporting.** Anthropic uses this label for the asset management use of the offering. Starting from holdings data, a team can generate IC memos, performance decks, portfolio reviews, and portfolio attribution.

**IC memo.** An IC memo is a document prepared for an investment committee, and it is one of the outputs that asset management teams generate from their holdings data.

**Investment thesis.** The thesis is the part of portfolio reporting that the team keeps. In Anthropic's description, Claude synthesizes positions and attribution while the people on the team shape the thesis.

**Claude for Google Workspace.** This product places Claude in Google Docs, Sheets, and Slides, where it is opened from the sidebar. Its purpose for finance users is to bring market data, filings, and internal research in straight from their sources without moving away from the document at hand.

**Claude Cowork.** Anthropic announced that this product is now just Claude, so that users no longer have to choose where to get work done. The update was rolling out to the Pro, Max, and Ultra plans when announced, and more plans were to follow.